**Environment work endpoints and who calls them**

The environment work endpoints of the Claude API (beta), Acknowledge Work among them, serve to orchestrate sessions with self-hosted sandbox environments. Their usual caller is the pre-built environment worker provided in the SDKs and CLI, which invokes them automatically. The endpoints are described for reference, and a developer does not need to invoke them directly. Acknowledge Work, for instance, is the call that takes a work item out of the queue and marks it `starting`.